Each standard read scope of the local Microsoft 365 connector for Claude Desktop opens one kind of data to Claude. `User.Read` covers the signed-in user's profile. `Mail.Read` and `Mail.Read.Shared` cover mail in the user's and shared mailboxes. `Calendars.Read` and `Calendars.Read.Shared` cover events in the user's and shared calendars, plus finding meeting times. `Files.Read.All` reads OneDrive and SharePoint files, `Sites.Read.All` reads SharePoint site content, and `Chat.Read` reads Teams chat messages, each limited to what the user can access. `OnlineMeetings.Read` covers the user's online meetings, and `offline_access` refreshes tokens without re-prompting.